**Split-pane teammates in Claude Code: inherited tool settings**

A split-pane teammate in a Claude Code agent team runs as a separate Claude Code process. From your session it inherits the `--tools` list and the deny rules, but it doesn't inherit `--allowedTools`. When `--tools` names the task-tracking tools (`TaskCreate`, `TaskGet`, `TaskUpdate`, `TaskList`, or `TodoWrite`), the teammate has them whatever model it uses. Any task-tracking tool that is left out of the `--tools` list, or that a deny rule names, is unavailable to the teammate.